A deny verdict leaves a trace on Anthropic's side as well as in whatever your own system logs. With Inference hooks, offered only to Claude Enterprise organizations, each request that your AI security server denies is recorded as a compliance activity, and the `reference_id` your server returned is included in it. Someone scanning the Activity Feed for these denials needs the activity's exact name, which is `inference_hooks_request_denied`.